On busy afternoons, agent sessions at Amara's company stall and then receive 503 errors. The trouble began when she added a slow lookup to the script that screens their outbound traffic.

The script is the request hook of Claude Code's self-hosted Agent Proxy, an executable named `request` that runs before Anthropic checks a request. The proxy limits how many hook runs happen at once through `SELF_HOSTED_AGENT_PROXY_HOOK_MAX_PROCESSES`. Past that number, requests wait, and the proxy answers 503 if no run ends within the timeout. A single run that doesn't exit within the timeout also produces a 503, and that request doesn't fall back to Anthropic's check. Amara's fix is to keep the hook fast, so each run ends quickly and waiting requests get their turn.